Priya is a backend developer whose team runs all of its infrastructure in one AWS Region, which is Amazon's term for a geographic location where AWS services are hosted. She wants to add a Claude model to an order-support service through Amazon Bedrock, and she needs to know whether the model she has picked can be used in that Region. So far she has been asking coworkers in chat and getting conflicting answers.

The reference that settles her question is the Amazon Bedrock user guide. It shows which Claude models are available by AWS Region in Amazon Bedrock. Priya opens the guide, looks up the Claude model she plans to use, and checks it against the Region where her service runs. That gives her an answer for Amazon Bedrock before she writes any integration code.